The Send plugin for Claude, which publishes HTML created in Claude as a sharable link, comes with two tools. Its Claude marketplace listing names them as `CreateDocument` and `EditDocument`. These two are the only entries under the Tools heading of the listing on claude.com.